**Token-bearing files left readable by srt on Windows**

The Anthropic Sandbox Runtime's Windows (alpha) profile read grant deliberately keeps package-feed configuration files readable, so that signing in to a private feed works inside the sandbox. As a result, a sandboxed command can read any token they hold. The files are `.npmrc` (npm), `pip.ini` and `pip.conf` (pip), `%APPDATA%\NuGet\NuGet.Config` (NuGet), `.m2\settings.xml` (Maven), `.gradle\gradle.properties` (Gradle), and `.gitconfig` and `.config\git\config` (git). Listing a file in `credentials.files` or `filesystem.denyRead` hides it from the user's own sessions; excluding it from the grant hides it from every session.